The share link for a Claude Code cloud or Remote Control session carries content from beyond the session's own code. Results of Claude's GitHub searches appear, and these can include private repositories that recipients cannot open themselves. Whatever a connector returned is visible too, such as emails, documents and Slack messages. Web pages that Claude read and screenshots it took are also part of what recipients see.